**Model × effort as a single search surface**

Model × effort is the set of all pairings of a Claude model tier with an effort setting, and a cost search should treat it as one surface. Handling the two choices in sequence, by fixing the model at default effort and tuning effort afterward, cannot reveal a stronger model that is cheapest at lower effort. A full factorial grid does reveal it, but only after paying for every cell, most of which lie in the expensive corner. The recommended way to search the surface is a staircase walk.